**Q: Our overnight job loops over thousands of product descriptions and calls `POST /v1/messages` for each. Nobody reads the output until morning. I assumed the price is the same however you send them?**

It isn't. The Message Batches API, part of the Claude API, processes large volumes of Messages requests with a 50 percent cost reduction. The endpoint is `POST /v1/messages/batches`.

What changes is the timing: batches are processed asynchronously rather than as a live exchange. A job like yours, with high volume and no one waiting on each reply, matches that model. The requests are still Messages requests, submitted through the batch endpoint instead of one at a time.